The task retention period in Claude Desktop's third-party mode, the number of inactive days after which tasks are deleted, has had two key names, and the app version decides which are read. On a version older than 19.28495.0, the name to use is `coworkSessionRetentionDays`. Versions from then on accept that spelling as well as the current one, which is `taskSessionRetentionDays`.